**Fresh proofs and ES256 keys in the MCP Inspector**

An authorization server may reply to the MCP Inspector's token request with `token_type: DPoP`. From then on, each request to the MCP server carries the token under the `DPoP` scheme along with a newly signed proof, and a `use_dpop_nonce` challenge gets a single answer. Should the authorization server disregard the proof and issue Bearer tokens, nothing changes for it. Behind this is a per-server ES256 key that signs a proof on each token request, created when the off-by-default, experimental DPoP option is turned on.